**Older models get marked down, right? I figured I'd save money by sticking with legacy Claude Fable 5.**

Not in this case. Claude Fable 5 has a higher base price than each current model listed here (input / output, per million tokens):

- Claude Fable 5: $10 / $50
- Claude Fable 5.2: $8 / $40
- Claude Opus 5.6: $4 / $20
- Claude Sonnet 5.6: $2 / $10
- Claude Haiku 5.5: from $0.10 / $0.50

Even its direct successor, Claude Fable 5.2, is 20% cheaper on both input and output. One discount that does apply is the Batch API, where requests are 50% off input and output prices. On Claude Fable 5 that works out to $5 / $25 per million tokens.